# Worked example: confirming a plugin promotion after a `503`

A release job in a Claude Enterprise organization promotes version 1.5.0 of the organization-owned `sales-toolkit` plugin. It uses the Plugins API through the Python SDK, with a key that holds `write:plugins` and `read:plugins`.

```python
client = anthropic.Anthropic()

plugin = client.organization.plugins.update(
    "plugin_01Hq3vX8kZcN2mB7pR4tY9wL",
    served_version_id="pluginver_01Jd5sK2nQ8wE4rT6yU1iO3p",
)
```

On success the returned plugin carries the new `served_version_id` and `served_version_pinned: true`. This run gets a `503` instead, which usually signals a temporary failure such as an unavailable scan result.

The job cannot conclude that nothing happened, because after any `5xx` the served version might have changed. Repeating the request is safe, so it retries with backoff up to a limit that the team chose. Before giving up, it reads the real state with `GET /v1/organizations/plugins/{plugin_id}`, which returns one plugin and requires `read:plugins`:

```python
plugin = client.organization.plugins.retrieve("plugin_01Hq3vX8kZcN2mB7pR4tY9wL")
print(f"served_version_id: {plugin.served_version_id}")
```

If the printed ID is `pluginver_01Jd5sK2nQ8wE4rT6yU1iO3p`, members are being served the intended build. When a `503` persists, the remaining options are another version or a support request.

The job handles other failures separately:

- **`409 scan_pending` or `400 scan_failed`:** content scanning is on, and the version is not one that members can be served.
- **`409` without an `error_code`:** an upload to this plugin or another served-version change is still running, so a retry shortly afterwards is appropriate.
- **`409 skill_name_taken`:** the plugin is in the library marketplace (the default destination for uploads), and an organization skill now uses the name of a skill in this version. Someone must pick another version, upload one with the skill renamed, or remove the organization skill in claude.ai.